Amara maintains a support bot built on Claude. She keeps a hand-typed list of the tools that another team's program offers, and the list goes stale whenever that team adds something.

If the other team's program is an MCP server, which is the component in MCP that provides tools, she can ask it directly. Her application's server holds an MCP client, the bridge that handles messages to MCP servers. The client sends a ListToolsRequest, which in effect asks, "What tools do you provide?" The MCP server replies with a ListToolsResult containing the complete list of available tools. Amara's server asks the MCP client for that list before making its request to Claude, then sends the tools along with the user's question. This exchange replaces her hand-typed list.